Taking the multiples observed in comparable transactions and applying them to the subject company's metrics yields a valuation figure that should be clearly labeled as illustrative on the slide. That figure is called the implied valuation. The method and the labeling requirement both come from the guidance on transaction comparables slides in `slide-templates.md`, the content mapping reference used by the Pitch Agent plugin's pitch-deck skill in the anthropics/financial-services GitHub repository.